`precondition` checks on the bucket resource guard against region errors in the Terraform file for a Claude Enterprise Frontier Safeguards (EFS) Amazon S3 bucket. One stops the apply outside the standard `aws` partition, meaning AWS GovCloud (US), China or another separate part of AWS:

```hcl
condition = data.aws_partition.current.partition == "aws"
```

The apply also stops when `AWS_REGION` or the AWS profile sets a region different from the `region` variable. A separate failure shows up later: "Test setup" fails for a bucket in any region other than the one entered in the Claude Console. Without a Console command, choose us-east-1, Anthropic's recommendation.